An engineer defending a design choice needs a document that states which option is recommended, explains the reasoning, reports what the sensitivity analysis on the weights found, accounts for each ruled-out option with its cause, and sets out the risks that remain in the recommended option. Those five elements make up the decision memo written in Step 6 of `trade-study-report`, a skill in the Claude for Manufacturing plugin.